The planning and prerequisite steps of an enterprise Claude Cowork rollout should be completed before anyone touches an admin console. They include assembling the rollout team, planning the Claude Desktop app installation, choosing the org architecture, and confirming endpoint and network prerequisites. The security review does not have to wait its turn, since it can run in parallel with the other steps.